Theory-heavy tutorials have not helped Oksana, a product engineer at a property management company. She understands that she should test her prompt, but she wants to watch somebody do it on a concrete case before trying it herself.

The Claude Academy course "Introduction to Evals" is built around a worked example. It teaches evals, which are tests on your own cases that give you a number to decide from. There are four main lessons, and each has the same shape. A short video comes first. The lesson then shows how Meridian built and ran an eval for one prompt. Meridian is a fictional engineering consultancy, so Oksana should treat it as a teaching example and not as a real customer story. After following Meridian's work, she builds an eval for her own prompt the same way.